Pushing new firmware to a zone of parking meters takes minutes and is hard to undo. The developer wants bad or unapproved requests from Claude turned away before anything starts.

With async tools on the Messages API, the application chooses a call's first `tool_result`, so the checks belong ahead of the background work. Validate the input and answer invalid input at once with a final `"status": "failed"` result, as Anthropic's Python loop does with "Missing input: package". A risky tool also checks its approval and its values against your own records at this point.

```python
zone = tool_input.get("zone")
if not isinstance(zone, str):
    return {"type": "tool_result", "tool_use_id": tool_use_id, "content": "Missing input: zone", "status": "failed"}
# check approval and values against your own records here
running[tool_use_id] = executor.submit(update_firmware, zone)
return {"type": "tool_result", "tool_use_id": tool_use_id,
        "content": f"Started the update of {zone}. It is still running.", "status": "running"}
```

`executor` is a `ThreadPoolExecutor`, and `running` holds futures by `tool_use` id. Only work that passed the checks is reported as running.